**How do I authenticate curl for user profiles on Claude Platform on AWS?**

*I was about to reuse my Anthropic API key in an `Authorization: Bearer` header. Is that right for the AWS endpoint?*

No, the Create User Profile request on Claude Platform on AWS is signed with AWS SigV4, AWS's request-signing scheme, using your AWS credentials. curl does the signing through `--aws-sigv4` and `--user`, and you add a session token header and a workspace header:

```bash
curl https://aws-external-anthropic.$AWS_REGION.api.aws/v1/user_profiles \
    -H 'Content-Type: application/json' \
    -H 'anthropic-version: 2026-10-21' \
    --aws-sigv4 "aws:amz:$AWS_REGION:aws-external-anthropic" \
    --user "$AWS_ACCESS_KEY_ID:$AWS_SECRET_ACCESS_KEY" \
    -H "x-amz-security-token: $AWS_SESSION_TOKEN" \
    -H "anthropic-workspace-id: $ANTHROPIC_AWS_WORKSPACE_ID" \
    -d '{"metadata": {}, "name": "Example User"}'
```

Set `AWS_REGION` first, because it appears in both the hostname and the signing string.